Claude Models on Google Cloud (Anthropic managed) uses the same model ID format as the Claude API. For the Claude 4.6 generation and later, that means the dateless format, as in `claude-sonnet-4-6`. For earlier models, it means the dated format with a hyphen before the snapshot date, as in `claude-haiku-4-5-20251001`:

```text
claude-{name}-{major}[-{minor}]
claude-{name}-{major}-{minor}-{YYYYMMDD}
```